**Keeping the Microsoft 365 refresh token with the OS broker (Claude Desktop on 3P)**

In a third-party (3P) Claude Desktop deployment, the Microsoft 365 refresh token remains in the hands of the operating system's identity broker when sign-in is made to depend on that broker. This works on Windows (Web Account Manager) and macOS (Company Portal SSO extension), but not on Linux, which lacks a broker. Every device needs updating first: an older app reads the value as `disabled`, so its sign-in goes through the browser. The setting is `required` on the managed-configuration key `microsoftAuthBroker`.

```json
{"microsoftAuthBroker": "required"}
```